**Q: I removed three rules from my Claude API agent's prompt and cost didn't budge. What did I do wrong?**

You may have deleted rules that the model was already ignoring. Ignored text is dead weight: it triggers no work, and it is nearly free while cached, so removing it will not cut cost. Your old transcripts can confirm this. For each deleted rule, count the artifact it demanded, such as a plan-file write or a narration phrase, and subtract the times that marker appears in the prompt itself. A corrected count near zero means the rule was being ignored. For savings, look at instructions with high corrected counts that cause redundant actions, such as repeated reads or duplicate lookups.